A DevOps lead at a game studio runs Claude Code cloud sessions on the studio's own infrastructure. He baked a policy file into the runner image, and it worked until a colleague added a few keys in the claude.ai admin console. After that, most of the file's rules stopped applying.

This is the default behavior. A Claude Code cloud session in a self-hosted environment does read the managed settings file in its runner image, but by default only when server-managed settings, the policy Claude Code fetches from a server, deliver no policy key. The exception is the set of keys that Claude Code reads from every admin source. To make both the runner image's file and the server-managed policy apply, he can opt in through the `managedSourcesBehavior` key, whose default is `"first-wins"` and whose other value is `"merge"`.